A reporting manager who assembles the quarterly statements also maintains the shareholder equity accounts, and she needs to know what her controls are supposed to safeguard in each area. The audit-support skill in Anthropic's finance plugin covers both in its table of relevant assertions by account type. Assertions are the qualities of an account that SOX 404 scoping identifies as relevant for testing. For equity, the key assertions are completeness, accuracy and presentation. For financial close/reporting, they are presentation, accuracy and completeness. The same three assertions apply to both rows, listed in opposite order. Among the eight account types in the table, these two are the only ones that include presentation. The skill says that qualified financial professionals should review the resulting workpapers and assessments.